**A 400 error that lists accepted events**

An error response with status 400 that names `user.tool_confirmation`, `user.tool_result`, `user.custom_tool_result` and `user.interrupt` tells you which events a capped session will take. Claude Managed Agents returns it when a session has reached or passed its beta spend cap, the session budget, and the client tries to begin something new. While at the cap, the session takes only events that settle existing work. A typical trigger for the rejection is sending `user.message`.